**Q: Our platform bills Claude API usage to customers' user profiles, and one request failed with `user_profile_billing_not_authorized`. Can the response tell me whether the customer never agreed or the permission lapsed?**

The response does not say which applies. The Claude API returns `user_profile_billing_not_authorized` with HTTP status 403 in two cases. In the first, the customer that the request's user profile represents has not authorized the caller to bill them. In the second, the authorization that the request's credential uses has ended.

Both cases carry the same error code. The error's `details` value is a `UserProfileBillingNotAuthorizedErrorDetails` object, which contains `error_code: "user_profile_billing_not_authorized"` and so repeats the code without distinguishing the two causes.